**How much state does a Rust event loop need to track for custom tools in Claude Managed Agents?**

Two collections cover it in the Managed Agents beta. A `HashMap` keyed by `call.id` holds calls that you approved and that wait for the server to echo your confirmation. A `HashSet` holds the IDs of calls that already have a result. Each `UserCustomToolResult` event moves its ID out of the map and into the set. Skip calls found in the set, because the server's result can arrive before the call itself.

```rust
let mut approved = std::collections::HashMap::new();
let mut closed = std::collections::HashSet::new();

// In the match, where Event is BetaManagedAgentsStreamSessionEvents:
Event::AgentCustomToolUse(call) if closed.contains(&call.id) => {}
Event::UserCustomToolResult(result) => {
    approved.remove(&result.custom_tool_use_id);
    closed.insert(result.custom_tool_use_id);
}
```

Place the guarded arm above the arm that runs custom tools.